Suppose a warranty-claims assistant on the Claude API originally cost $0.10 per task. Its developer kept one change that brought this to $0.07, then tried a second and measured $0.06. Her spreadsheet compares everything with the original figure and credits the second change with a 40% saving.

That overstates the effect. In Claude API cost optimization, only the first lever (a single cost-cutting change, such as prompt caching) is measured against the original baseline. Each later lever is compared with the previous kept configuration, so the second change is judged on $0.07 versus $0.06, alongside pass rate. Had the first change been reverted, the reference would not have moved.

Each lever also ships as its own diff. With one lever per diff, a revert removes exactly that change, and a shift in pass rate or cost per task can be attributed to it.